**Early stops as part of working with progress updates**

An early stop is the case in which a Claude API response ends sooner than it otherwise would. Such responses can occur, and Claude Platform documents how to handle them as part of progress updates, the blocks that supporting models write within Claude's thinking feature. The guidance sits beside three related points: which models write the updates, where the blocks are positioned and how they stream.